# Onboarding Letter: Your First Japanese-Language Project on Google Cloud

Welcome to the team. Before you write any code for the Japanese product-description tool, sort out two decisions about Claude.

The first is which Google Cloud offering the project uses, because there are two. For multilingual support, meaning Claude's ability to read and write many languages, Claude Models on Google Cloud (Google managed) lists the Messages API as its sole API, covering all models. Claude Models on Google Cloud (Anthropic managed) lists the Messages API and adds Managed Agents. A design built on the Messages API fits either one. A design built on Managed Agents matches the Anthropic managed listing.

The second decision is the model. Needing Japanese will not narrow the field, since multilingual support is part of every Claude model, whatever its tier. The real choice is a trade among three things: the quality of the multilingual output, the cost, and the latency. Compare the tiers with all three in view.

You will come across zero-shot Global-MMLU scores, from a test set that extends MMLU to 42 languages. For Japanese they are 99.5% for Claude Fable 5.2, 99.0% for Claude Opus 5.6, 98.7% for Claude Sonnet 5.6 and 97.4% for Claude Haiku 5.5, all with adaptive thinking at the `max` effort level. Each figure is a percentage of that same model's English score. It tells you how Japanese compares with English inside one model and is not meant for ranking the models. Gaps below about 1 percentage point fall within measurement noise, so test Japanese on our own product text before you commit to a tier.